**Worked example: finding module files for an Electron meeting app with the Zoom plugin**

A developer is using the partner-built Zoom plugin for Claude, from the GitHub repository anthropics/knowledge-work-plugins, and wants the reference files on auth, recording and polling in the Zoom Electron SDK. The plugin's module map for the Electron Meeting SDK, an index that groups those files under headings, shows where each one sits.

**Auth.** The developer starts under "Bootstrap and auth". That heading lists `zoom_auth` together with `zoom_electron_sdk` and `zoom_meeting`, and each is given as a file named `module-<name>.md`. The file to open is `module-zoom_auth.md`.

**Recording.** Two entries have recording in their names, and they fall under different headings. The module `zoom_meeting_recording` is the last of the six "Core meeting controls", following `zoom_meeting_audio`, `zoom_meeting_video`, `zoom_meeting_share`, `zoom_meeting_participants_ctrl` and `zoom_meeting_chat`. The module `zoom_setting_recording` belongs to "Settings", which also contains `zoom_setting`, `zoom_setting_audio`, `zoom_setting_video` and `zoom_setting_share`. Audio, video and share are paired across the two headings in the same way.

**Polling.** Although `zoom_meeting_polling` has the same prefix as the core controls, the map does not count it among them. It is one of six modules classed as "Advanced/optional", with `zoom_rawdata`, `zoom_meeting_webinar`, `zoom_meeting_ai_companion`, `zoom_meeting_whiteboard` and `zoom_meeting_qa`.

The developer ends up with four files drawn from four headings:

```
module-zoom_auth.md
module-zoom_meeting_recording.md
module-zoom_setting_recording.md
module-zoom_meeting_polling.md
```